Newly in charge of a fitness-coaching app's Claude Console organization, an engineer finds keys called "test" and "test2", workspaces nobody recognizes, and invitations nobody remembers sending. He wants a recurring routine instead of a one-off purge.

The recommended practices for the Claude Platform Admin API make a ready checklist:

- Give workspaces and API keys meaningful names and descriptions.
- Audit member roles and permissions regularly.
- Archive unused workspaces, and delete pending invites that are no longer needed.
- Monitor API key usage, audit each key's `expires_at` (`null` means no expiration), and rotate keys periodically.

Renaming a key with the Python SDK:

```python
import anthropic

client = anthropic.Anthropic()

api_key = client.organization.api_keys.update(
    "apikey_01Rj2N8SVvo6BePZj99NhmiT", name="workout-planner-production"
)
```

Rotation has a manual step: replacement keys are created in the Claude Console, because the Admin API only reads, renames and changes the status of existing keys.